One integration test for a football-statistics site fails now and then. It waits for the agent to finish a match report, asks for the output files straight away, and finds none. Stepping through slowly in a debugger, the developer always sees the report.

The cause is timing in Claude Managed Agents. Between the `session.status_idle` event, which signals that the session has gone idle, and the output files appearing in `client.beta.files.list`, there is a brief indexing lag of about 1-3 seconds. An empty list calls for one or two retries:

```typescript
import { setTimeout as sleep } from "node:timers/promises";

const list = () =>
  client.beta.files.list({
    scope_id: session.id,
    betas: ["managed-agents-2026-04-01"],
  });

let files = await list();
for (let i = 0; i < 2 && files.data.length === 0; i++) {
  await sleep(2000);
  files = await list();
}
```

This TypeScript loop uses the SDK's beta Files calls, and the two-second wait is the developer's own choice.